**Need to stop the Claude Console from buying credits automatically. How?**

Turn off auto-reload, the setting that purchases more credits whenever your balance falls below your chosen threshold. Go to the Billing page in the Claude Console and click "Manage auto-reload," which is the button shown in the Credit balance section while auto-reload is on. Click "Turn off," then confirm by clicking "Turn off" a second time. After that, keep an eye on your balance, because an organization on prepaid credits that runs out can't call the Claude API or use the playground until it adds more.